**Isn't every Claude Console organization entitled to enable the Compliance API on its own? I'm an admin, we have no parent org, and I still can't.**

Not every one. Self-service access to the Compliance API covers Claude Enterprise organizations and *eligible* standalone Claude Console organizations.

For a Console organization on the Claude API, the trouble shows up in one of two ways: the **Compliance** page returns a page-not-found error, or it loads without the **Compliance API** section. The two checks to make are that you hold the admin role and that your organization has no parent organization. You've confirmed both, so your organization might not be eligible for self-service enablement. Contact your account team or Anthropic support at `support.claude.com`.